`fallback` is the content block type that appears when a different model takes over a refused turn in a Claude API request with Resumable Messages enabled (beta). What follows this block can repeat earlier material. Any text from the refused output that has no tool result after it is begun again by the new model, after the `fallback` block. Refused text that a tool result does follow is handled differently: the new model sees that text.